An analyst at an energy company set up a recurring morning briefing in Cowork. A developer building a timeline of her automated work wonders whether those cloud runs appear under her name, and why one of this week's runs seems to be dated earlier.

In the Compliance API for Claude Enterprise, each cloud run of a Cowork scheduled task takes place in a remote session with the same owner as the task. Because the analyst created the task in Cowork, the sessions are user-owned. A `user_ids[]` filter naming her on `GET /v1/compliance/apps/sessions/remote` matches them.

The dates have a separate explanation. A run can start a new session or continue an existing one. When it continues one, `created_at` is the time that the session began, not the time of the run, so the timeline cannot treat that field as a run time.